**No error branch fires when the model changes**

An engineer might write a handler expecting the Claude API to reject a history whose `thinking` blocks came from a different model. As of 2026-09-03, that handler would not run: the response is HTTP 200. Handing a Claude Opus 5 conversation to Claude Fable 5.1 succeeds, the reverse handoff succeeds, and so does going from Claude Fable 5.1 to Claude Opus 5 and back. These cases are called an upgrade, a downgrade and a round trip, and together they are forms of a mid-conversation model switch.